Suppose a developer starts a Claude Managed Agents session and realizes midway that the project's memory store (public beta, persistent text documents shared across sessions) was left out. That session has to go without the store, and a new session that lists it in `resources[]` at creation is the way to give the agent access. Attachment happens only at that moment. The method a developer might reach for, `sessions.resources.add()`, does not take resources of type `memory_store`.